A structured triage cannot fully assess the factors behind likelihood of confusion, so attorney judgment is needed for a trademark clearance opinion. So is a full professional search: TESS, state registries, common law sources, international registries, domain and social, plus trade dress and design marks where relevant. This account of what an opinion demands comes from `clearance`, the first-pass skill in Anthropic's `ip-legal` plugin in the anthropics/claude-for-legal repository, which does not itself deliver such an opinion.